**Q: I assumed the Outcomes grader in Claude Managed Agents reads the writer agent's thinking and runs once at the end. Right?**

Both assumptions are mistaken. In Outcomes, part of the Managed Agents beta, the grader is a checking agent with its own context window. It cannot see the writer agent's reasoning and has no idea what shortcuts were taken. It also runs repeatedly. After each writer turn it rereads the artifact, meaning the deliverable such as a research brief, against the rubric you wrote. It then either passes the artifact or hands back a per-criterion list of gaps. The writer revises, and the grade-and-revise loop runs again, up to a cap that you set.